Replacing the value of a header that a Claude API telemetry destination sends with each OpenTelemetry delivery takes two fields in the update body: the header with its new string value, and `endpoint_url`, which may simply repeat the current URL. Removing a header takes a `null` value under its name. Matching ignores case, so `X-Team` and `x-team` refer to one header, and unmentioned headers stay as they are. This merge is how the `headers` parameter of Update a Telemetry Destination works.

```json
{"headers": {"x-team": null}}
```